A consultant named Devraj supports three clients. One logs employees in through Microsoft's directory, which he still calls Azure AD, another uses JumpCloud, and the third uses Duo. All three want company logins for Claude, and he is looking for instructions that match each vendor.

The feature is single sign-on (SSO), offered on Claude Team plans, Enterprise plans and Claude Console organizations. WorkOS is Anthropic's provider for domain verification and SSO setup, so the guides for each Identity Provider are in the WorkOS integration documentation at workos.com/docs/integrations. Anthropic points to these guides:

- Okta SAML
- Entra ID SAML (formerly Azure AD)
- Google SAML
- OneLogin SAML
- JumpCloud SAML
- Duo SAML

For the Microsoft client, Devraj should open the Entra ID SAML guide at workos.com/docs/integrations/entra-id-saml. The other two clients have their own JumpCloud SAML and Duo SAML guides.